When reviewing a plan to run Claude Mythos 5.2 or Claude Fable 5.2 through Amazon Bedrock, look for two assumptions: that the set of tools can be changed once a conversation is under way, and that credit for fallbacks will apply. Neither assumption has backing, since Anthropic's docs name neither model on Bedrock for the corresponding features, which are called mid-conversation tool changes and fallback credit. The plan should hold up without them.